**Same messages, two words swapped**

Text on claude.ai's Security posture page that speaks of a "reason" being hidden, unloaded or deleted refers to what other messages call a comment. In the refusal messages, "accepted risk" similarly stands in for "attestation." The swap to "reason" also carries into the clear confirmation wherever it brings up the comment. This wording is used for an accepted risk on an automatic control or an information-only control.